**Pairing conversation: a first Rust tool for EFS storage**

Two engineers are writing a Rust program that uses the Admin API to set up customer-owned storage on Google Cloud Storage for Enterprise Frontier Safeguards (EFS), a beta feature. Customer-owned storage holds a workspace's Sealed Safety Data in a bucket in their own cloud account.

**Ines:** We depend on the Anthropic Rust SDK already. Can I start on the storage calls?

**Tomek:** One step comes first. The Rust SDK's Admin API methods sit behind the `admin` feature, so turn that on:

```bash
cargo add anthropic --features admin
```

**Ines:** Done. Where does the credential go?

**Tomek:** In the environment. Put the `org:admin` access token in `ANTHROPIC_AUTH_TOKEN` and make sure `ANTHROPIC_API_KEY` is unset. The account behind the token needs the admin role. The Python, TypeScript, C#, Go, Java, PHP and Ruby SDKs and the `ant` CLI read that variable under the same condition.

**Ines:** And the beta header?

**Tomek:** That depends on the call. On External Storage requests, the ones about Anthropic's record of our bucket, the SDK adds `anthropic-beta: efs-2026-10-01` itself. On a workspace request that sets `inference_data_privacy`, it adds nothing of the kind. Our attach and detach code has to hand `efs-2026-10-01` to the SDK.

**Ines:** For refused requests I planned to print the error and search its text for the code.

**Tomek:** That works in the other seven SDKs, where the error text includes the response body with `error.details.error_code`. Rust's error text leaves the body out, so call `error_code()` on the API error.